A ticketing company runs its seat-map MCP server on a private Kubernetes cluster. The team wants the cluster's own identity to prove who it is to Anthropic, so that nobody pastes credentials into the deployment.

Programmatic access for MCP tunnels on Claude Platform (research preview, access by request) works this way, through Workload Identity Federation. It needs a registered OIDC issuer for the identity provider that the tunnel stack presents tokens from, such as a Kubernetes cluster, AWS IAM, Google Cloud, or GitHub Actions. If the organization has none, register one on the **Issuers** tab of the Claude Console's Workload identity page (`platform.claude.com/keys/workload-identity`).

It also needs a federation rule with the `workspace:manage_tunnels` scope. Turning on **Set up programmatic access** while creating the tunnel reveals a **Federation rule** picker. Select an existing rule with that scope, or click **Create federation rule** to make one inline.